**Pairing bank lines with the books at month end**

It is the last day of the month at a veterinary practice, and Adaeze, the office manager, has to make the bank's list of transactions agree with the practice's books in DualEntry. She would like this job, called reconciliation, to go faster.

The DualEntry plugin for Claude lets users review bank-match suggestions to speed up reconciliation, according to its Claude marketplace listing. Five of its tools are about banking:

- `list_bank_match_suggestions`
- `create_bank_match`
- `get_bank_match_status_counts`
- `get_bank_transaction`
- `list_bank_transactions`

By name, these cover listing suggested matches, creating a match, counting matches by status, and fetching one bank transaction or a list of them. Adaeze reviews the suggestions in the Claude conversation, and her existing DualEntry role and permissions govern her access.